The webinar "How to Roadmap with Decisions Rather Than Dates," with Will Larson of Imprint, covers minimizing cross-functional approval gates. The method it names is clear automatable interfaces, and its listed example is "Linear issues being resolved automatically by an internal harness." Larson's session includes the topic in its discussion of how to operate in a decision-constrained engineering organization.